**Trying Claude Managed Agents on one machine of your own**

A developer who wants to run Claude Managed Agents on one machine, with every session placed in its own sandbox container, needs a server, a database for it, and something that runs the sessions. In self-hosted Claude Managed Agents, PostgreSQL is that database, and a set of workers runs the sessions. Docker Compose brings up all three pieces together on one host. This development setup is called the Compose stack.